**Chain-of-thought reasoning in Anthropic's generated templates**

Chain-of-thought reasoning is a prompting practice that gives Claude time and space to collect its thoughts before answering. Anthropic says it allows more thorough and well-reasoned responses to complex queries. Templates from the Anthropic Console prompt generator, announced on May 20, 2024, use it, as in this example for recommending products from a customer's previous transactions:

```
In a <scratchpad>, brainstorm 3 different product recommendations you could make to this customer based on their transaction history. For each potential recommendation, provide a brief rationale explaining why you think it would be a good fit for this customer.
```